A plant's IT administrator has set a burden figure in a variable, while the plant profile holds a different one, and she wants to know which will be used in tomorrow's quotes. In the Claude for Manufacturing plugin, the quote-build skill resolves each labor, burden and margin rate in a fixed order, set by the "Resolving a rate" part of `shared/secret-config.md`:

1. The `MFG_*` variable, if it is set.
2. A confirmed rate in the plant profile.
3. A placeholder in the plant profile.
4. Nothing.

Her variable comes first, so it wins over the profile value. If it were unset, the confirmed profile rate would apply, and a placeholder would be used only when no confirmed rate existed. When the search ends with nothing, the cost line that needs that rate is blocked.